**Q: I've administered Workday for years. If staff start making requests from Claude through Sana from Workday, the roles and approval chains we've already configured still apply, right?**

Right. According to the Sana from Workday listing in the Claude marketplace, each request made through the connector follows the roles, permissions, approval chains and audit controls already configured in Workday. The listing states this for every request, and it names all four kinds of control. It also describes data access in the same terms: Sana and other enabled agents use the worker and organization information that each person is allowed to see, then complete supported actions in Workday.